**`mcp_oauth_validate` (Anthropic Python SDK, beta)**

`client.beta.vaults.credentials.mcp_oauth_validate(credential_id, *, vault_id)` is a beta method on the credentials resource, which is nested under vaults. It calls POST /v1/vaults/{vault_id}/credentials/{credential_id}/mcp_oauth_validate and returns a `BetaManagedAgentsCredentialValidation`. The signature has two arguments: `credential_id` comes first, and `vault_id` follows the `*`, which makes it keyword-only. In the snippet, `client` is an instance of the SDK client.

```python
validation = client.beta.vaults.credentials.mcp_oauth_validate(
    credential_id,
    vault_id=vault_id,
)
```